**We're moving part of our traffic to Claude Models on Google Cloud (Google managed). As long as we keep sending the same user profile IDs, programs follow along, yes?**

Sending the IDs isn't sufficient there. On Claude Models on Google Cloud (Google managed), and likewise on Amazon Bedrock, a platform that sends user profile IDs also has to link its cloud accounts: the Google Cloud projects or AWS accounts the requests come from. Without that link, Anthropic can't tie the IDs on a project's requests to your user profiles. The programs that apply to a user profile then don't take effect on those requests. Before you link, know that you can't unlink a project yourself and that linking can change the project's access.